Lucía builds her own application on Claude and reads that Anthropic worked with a circuit board company to improve the model. She asks whether such gains stay with that one partner or reach her too. Anthropic addressed this in its December 12, 2025 article on Diode Computers. It says that when it uncovers gaps in Claude's capabilities on domain-specific tasks requiring deep subject matter expertise, it can partner with experts in the field to teach Claude to improve on those tasks. According to Anthropic, the knowledge is encoded in the Claude models that are released publicly, so that all users of Claude models benefit. It names three places: Claude Code, claude.ai, and users' own Claude-powered systems and applications. Lucía's application falls under the third.